**A question for the MCP receiver's owner**

Would this MCP server or gateway refuse a request that carries a vault credential but no agent token? For self-hosted Claude Managed Agents, where an agent's entry can send both the credential and a signed token naming the agent, the receiver's owner has to answer that and confirm the refusal. Testing from your side leaves the question open: a session can't demonstrate the rejection, and neither can the gateway test command, `cma-server check-gateway`.